**End of turn versus end of work in async tools**

An end of turn, signaled on the Claude API by `stop_reason` set to `end_turn` and no tool call in the response, can occur while an async tool call is still running. Claude may be reporting on one call while a second continues, or replying to the user. Nothing has gone wrong in that case. The tool loop, however, must not exit there, or the running call's result is never sent. It continues until no call is running.